# A comparison of legacy generation settings across Claude models

Two groups of Claude API settings often survive in older code: the sampling parameters (`temperature`, `top_p`, `top_k`) and `budget_tokens`, a token budget for thinking. Whether they work depends on the model that receives them.

| Model | Sampling parameters | `budget_tokens` |
|---|---|---|
| Claude Opus 5.6, Sonnet 5.6, Opus 5.5 | 400 | 400 |
| Claude Opus 5, Opus 4.8, Opus 4.7 | 400 | 400 |
| Claude Fable 5, 5.1, 5.2 | 400 | 400 |
| Claude Haiku 5.5 | 400 for non-default values | 400 |

For the sampling column, the cure in every row is removal. For the budget column, the replacement is adaptive thinking:

```json
"thinking": {"type": "adaptive"}
```

Claude Haiku 5.5 pairs that setting with `output_config.effort`. It also rejects a third habit that code from Claude Haiku 4.5 may bring along, assistant prefill, in which the request ends with an `assistant` message. Such code should finish `messages` on a user turn and rely on structured outputs.

On Claude Opus 5.6, Claude Sonnet 5.6 and Claude Opus 5.5, the error text can be misleading. A request with `budget_tokens` can come back with `"thinking.type.disabled" is not supported for this model`, the same message that `thinking: {type: "disabled"}` triggers. Omitting `thinking` and steering depth with `output_config.effort`, which defaults to `medium`, resolves both.

Older models that still accept `budget_tokens` impose an ordering rule: the budget must be strictly smaller than `max_tokens`, and setting the two equal is enough to cause a 400.